**Values outside Claude Code's beta-value retry**

Claude Code's retry without a rejected beta value, which resends a request after an LLM gateway's `400` refuses an `anthropic-beta` value by name, has exclusions. A value that has a retry of its own, such as advisor or tool search, is handled by that capability's retry instead. A value Claude Code doesn't recognize is never dropped: if a developer set it through the `ANTHROPIC_BETAS` environment variable, it stays on each request, and the `400` keeps coming back until the developer removes the entry.